An in-house deal lawyer set up Anthropic's Corporate Counsel Plugin (`corporate-legal`, from the claude-for-legal repository) months ago. A new acquisition has now landed on his desk, and he needs to prepare the plugin for this particular transaction.

The setup command has a flag for that purpose:

```
/corporate-legal:cold-start-interview --new-deal
```

The `--new-deal` flag runs per-deal setup, and it applies to the M&A module only. Modules are the plugin's four practice areas, and the same command also accepts an option that names one of them:

```
/corporate-legal:cold-start-interview --module [m&a | board | public | entities]
```

The four values correspond to M&A deals, board and corporate secretary, public company governance, and entity management. Without either option, the command runs the modular cold-start interview that covers module selection and each active area.